**Doesn't the transparency log exist from the moment Access Transparency is enabled? Its endpoints all say 404 for us.**

Enablement alone doesn't create it. The log (beta) comes into being when Anthropic records the first Access Transparency event for your organization, and until then every transparency log endpoint answers `404`. During that period `axt-verify`, Anthropic's verifier for the log, ends with exit status `3`, and this is expected.

Watch your Activity Feed to know when it stops being expected. If the endpoints are still returning `404` more than a few days after the feed first shows an Access Transparency event, escalate. That holds whether or not the event has a `transparency_log_leaf_index`, the field giving its position in the log.